**A helper function that wiped the cap**

Tomás maintains an internal Python wrapper around his team's agent sessions. Its update helper has a default argument of `None` for the spending limit and forwards it on every call. He notices that sessions touched by the helper end up with no limit.

The cause is how Claude Managed Agents (beta `managed-agents-2026-04-01`, `anthropic>=0.121.0`) reads the `budget` parameter, which holds a session's enforced spend cap. On `sessions.update`, `budget=None` is an explicit instruction to remove the cap, while leaving `budget` out keeps the current cap as it is. These are two different requests, and removal cannot be reversed.

Tomás gives the helper a sentinel default, so `budget` is sent only when a caller supplies it:

```python
BETAS = ["managed-agents-2026-04-01"]
UNSET = object()

def update_session(session_id, budget=UNSET, **kwargs):
    if budget is not UNSET:
        kwargs["budget"] = budget  # None here removes the cap for good
    return client.beta.sessions.update(session_id, betas=BETAS, **kwargs)
```